**Self-test: retrieving agent artifacts in Claude Managed Agents (beta)**

**1. A TypeScript loop over a session's files tries to download every entry. What is missing?**

```ts
for await (const f of client.beta.files.list({
  scope_id: session.id,
  betas: ["managed-agents-2026-04-01"],
})) {
  const resp = await client.beta.files.download(f.id);
  const text = await resp.text();
}
```

*Answer:* The guard `if (!f.downloadable) continue;` belongs at the top of the loop body. The list returns the input files mounted into the session alongside the outputs. For logging, each entry also offers `f.filename` and `f.size_bytes`.

**2. How do you get the same listing from the `ant` CLI?**

*Answer:* Run `ant beta:files list --scope-id <session_id> --beta managed-agents-2026-04-01`.

**3. The filtered list endpoint returns an error. The agent wrote a Markdown summary and a PNG chart to `/mnt/session/outputs/`. What can you recover without the filter?**

*Answer:* The summary. Send another `user.message` asking the agent to `read` the files in that directory and return their contents, which arrive as `agent.message` text. The technique handles text files only, so it cannot deliver the chart. It also spends output tokens, which makes it a way to get unblocked and a poor primary path. The same fallback serves an SDK too old to support `scope_id`.

**4. The session runs in a self-hosted sandbox, where tools execute in your own infrastructure. Where do deliverables go?**

*Answer:* They go wherever you direct them. Such a sandbox lacks `/mnt/session/outputs/`, and its worker uploads no deliverables. Give the full path of an output directory under the working directory in the agent's system prompt, then collect the files yourself.